# Lookup table: where each value lives in an Anthropic PHP SDK stream

A stream from `$client->messages->createStream` (Anthropic PHP SDK v0.5.0 or later) yields events one at a time. Some values are read from a delta, the fragment of content that an event carries. Others are read from the finished message that `Anthropic\Lib\Streaming\MessageAccumulator` builds out of all the events. In the table, `$event` is the loop variable of `foreach ($stream as $event)` and `$message` is the result of `$accumulator->message()`.

| Value wanted | Expression | Condition |
|---|---|---|
| Next piece of text | `$event->delta->text` | The event is an `Anthropic\Messages\RawContentBlockDeltaEvent` and its delta is an `Anthropic\Messages\TextDelta`. |
| Next fragment of tool input | `$event->delta->partialJSON` | The delta is an `InputJSONDelta`. |
| Output token count | `$message->usage->outputTokens` | The events have been accumulated. |
| Stop reason | Part of `$message` | The events have been accumulated. |
| Parsed tool input | Part of `$message` | Input that isn't valid JSON comes back empty, so validate it before running the tool. |

**Reading the first two rows.** Confirm the classes of the event and of its delta with `instanceof` before echoing text. In `partialJSON`, the last four letters are capitals. These fragments suit live display.

**Reading the last three rows.** Joining deltas by hand is the wrong route to a finished message. The accumulator does the assembly and supplies parsed tool input, the stop reason and usage together.

**On the beta endpoint.** Streams from `->beta->messages` differ in two places. Their events and deltas are the `Beta`-prefixed classes in `Anthropic\Beta\Messages`, so the `instanceof` tests must name those classes. The accumulator is obtained from `MessageAccumulator::forBetaMessages()` where a standard stream uses `MessageAccumulator::forMessages()`.